The old look can still appear for someone who has the new look in Claude, the beta layout rolling out gradually on Free, Pro, Max and Ultra plans. It may show the first time Claude loads after sign-in, or when a new device is used. Reload the page, then open a new chat. Shared artifact links open with the old look as well.